Three weeks before leaving his job, a sales representative named Felix decides to open a personal Claude account. His company-issued phone is on the desk, and he figures he can use its number now and swap in his own later.

That swap isn't possible. Once a phone number has been verified for a Claude account, there is no way to change the number associated with that account. Verification happens at sign-up, when Claude texts a code to the number and the user enters it. For this reason, users should verify with a phone number they will have access to long-term. Felix should enter his personal mobile number, provided it comes from one of Claude's supported locations and can receive text messages, since the work phone goes back to his employer.